**Worked example: tracing a Claude Tag channel's instructions**

An administrator wants to know who wrote each part of a channel's standing guidance. The Claude Tag API (beta, Claude Enterprise only) joins the `instructions` text of every level, broadest first, with a blank line between.

Suppose that the organization's Slack defaults, the workspace and the channel all hold text. A `GET` with `include_inherited` set to `true` returns the joined text. In `sources`, the field that names origins, the instructions entry is a list with three items in this order:

1. `slack_default`, the Slack defaults
2. `slack_workspace`, the workspace
3. `slack_channel`, the channel

The second item looks like this:

```json
{"type": "slack_workspace", "slack_workspace_id": "slws_011CZkZnWa7xPc3uJfZe5LgT"}
```

Any type with an ID field always fills it, so the workspace ID is never `null`. The channel item carries `slack_channel_id`. The `slack_default` item has no ID field, and neither does `default`, the type for a built-in default.

The list settles the order but gives no boundaries, so it can't be used to cut the joined text apart. The administrator fetches each piece separately instead. A stored-values read of the channel, with `include_inherited` at its default of `false`, yields the channel's own text, and its instruction source list can name nothing but the channel. The same read on the workspace yields the workspace's text. The Slack defaults' text is found in claude.ai.

Had no level contributed any text, the list would have been empty.